**Inspecting or editing one Sentry project**

To look up users seen in a Sentry project's error events by email, id, ip or username, pass `query` to the `users/` sub-path of the project URL:

```
/api/0/projects/{org}/{project}/
```

Sibling sub-paths give inbound data filters (`filters/`), `releases/`, `environments/` and client DSNs (`keys/`, which supports GET and POST). The project URL itself accepts GET, PUT and DELETE; fields such as `name`, `slug`, `platform`, `subjectPrefix` and `resolveAge` go in the PUT body. A cross-organization list of accessible projects comes from `GET /api/0/projects/`. This description follows the `sentry-api` skill reference in Anthropic's claude-tag-plugins repository.